# Decision guide: setting `ttlMs` and `cacheScope` on an MCP discovery result

A Model Context Protocol (MCP) server on specification version 2026-07-28 answers a `server/discover` request with a `DiscoverResult`, the object that advertises its versions and capabilities. Two required fields in that object govern caching, and each settles a different question.

## How long may the response be kept?

`ttlMs` is a number of milliseconds. It is a hint from the server about how long the client MAY cache the response before fetching it again, and it works like the max-age directive of HTTP Cache-Control.

- **Choose 0** when the answer should not be treated as fresh at all. The response SHOULD then be considered stale immediately, and the client MAY re-fetch each time it needs the result.
- **Choose a positive number** when reuse is acceptable. The client SHOULD treat the result as fresh for that many milliseconds, counted from when it received the response. A value of `3600000` gives one hour.

## Who may reuse it?

`cacheScope` accepts exactly two values, which parallel HTTP `Cache-Control: public` and `Cache-Control: private`.

| Value | Use it when | What caches may do |
|---|---|---|
| `"public"` | The response contains no user-specific data | Any client or intermediary, such as a shared gateway or caching proxy, MAY store it and serve it across authorization contexts |
| `"private"` | Reuse has to stay within one authorization context | The response MAY be cached and reused only in that same context |

Under `"private"`, caches MUST NOT be shared across authorization contexts. A request made with a different access token, for example, requires a different cache.